Stopping the running stack is only the start when a team no longer needs its tunnel and wants no credentials left behind. The tunnel then has to be archived in the Claude Console, and after that the credentials kept by the deployment have to be deleted. Those three actions make up the teardown procedure for MCP tunnels, which Claude Platform offers in research preview.